**A `completed` result with no `content` passes validation. Good enough?**

*I've built plenty of job queues, and a status flag is normally all you need to close a task. The Claude Messages API didn't complain when I closed an async tool call that way.*

The API does accept it, but acceptance doesn't make it a safe pattern. An async call is one you first answer with `status: "running"` and finish with a later `tool_result`. If that closing `completed` result has no `content`, Claude might call `wait`, the tool it uses to pause until results arrive, expecting more output from a job that is already over.

Give the final result a short sentence such as `Job 12 has finished.`, even when earlier running results delivered all the output.